**Our Claude design system was built from a GitHub repo and we've just changed our colors. How do we update it, and will last month's decks follow along?**

For a design system that came from code, change the code and then sync from GitHub again. The new sync keeps your notes and page edits. Existing work won't change on its own: every deck and design holds its own copy of the design system from when it was made. To bring last month's decks up to date, ask Claude to update them. Design systems in Claude are a beta feature on Pro, Max, Ultra, Team and Enterprise plans.